**Refused connections in an MCP server's log**

An operator may see refused connections from Claude Desktop on 3P in the log of a managed MCP server. They come from the app's opening attempt, which always goes out with no certificate. The server's response decides what follows. A rejected TLS handshake, a connection reset, or a status of HTTP 400, 403, 495, or 496 leads to a second attempt that includes the certificate. HTTP 401 does not, and neither does any other reply outside that list. This is how Claude Desktop handles TLS client certificates, also called mutual TLS.